When a Claude reply breaks off because of length, the question is which ceiling it hit. If it was the cap that the developer put in the Messages API request, a larger cap or a continuation of the response fixes it, and `stop_reason` reads `max_tokens`. If the model's context window filled up, the output counts as truncated, and `stop_reason` reads `model_context_window_exceeded`. This guidance covers ordinary requests. Those using the beta Resumable Messages feature, where a turn can cover multiple requests, handle either value by the Resumable Messages procedure.